# Questions and answers: temporary or lasting background session failures in Claude Code

These answers apply to Claude Code installed through npm, when the background service, the process that hosts background sessions, fails to start.

**Which error codes can an npm update cause?**
While `npm install -g @anthropic-ai/claude-code` is replacing the binary, the failure commonly names `EACCES`. It can name another code instead, such as `ENOENT` or `ENOEXEC`. On Windows, `EUNKNOWN` or `EPERM` can show up in that window.

**Does Claude Code retry without my help?**
Yes. It waits up to ten seconds for the reinstall to finish. From v2.1.257, it waits up to two minutes while an npm install of Claude Code is visibly still running on the machine. When even that isn't enough, it reports:

```text
Claude Code is being updated by npm on this machine (still not runnable after 2 min, EACCES) — try again when the update finishes
```

**What should I try first?**
Pause for a few seconds, then open the session or dispatch again. If the message says Claude Code is being updated, let the update finish before retrying.

**`EACCES` keeps returning and nothing is installing. What now?**
Your user account can't run the installed binary. Inspect the permissions on the binary and on its directory, or reinstall Claude Code.

**`EUNKNOWN` keeps returning on Windows. Is it the same problem?**
No. An `EUNKNOWN` caused by a reinstall clears when you retry after the install finishes. One that persists across retries has another cause, usually a software restriction policy such as Group Policy or AppLocker. On v2.1.212 or later, with no npm install running, ask your Windows administrator whether such a policy blocks the Claude Code executable.